**Q: Over the past year our users have installed Claude for M365 three ways: store listings for each app, an enterprise sideload, and a custom manifest that points at our own cloud. Does each one have its own data on the machine?**

No. On a given device, all three read and write one shared store. Every Claude for M365 add-in is served from the same address, `https://pivot.claude.ai`, whether it came from a per-app store listing, an enterprise sideload, or a custom manifest aimed at your cloud. The add-in keeps its data in browser storage, and a browser ties storage to the address of the page. One address therefore means one store per device, regardless of how many install routes your users have been through.